A direct connection to Anthropic is required for Claude Code (local mode) to be covered under a Claude Enterprise organization's Business Associate Agreement (BAA). After the organization applies the HIPAA configuration, the setting that extends the BAA to local sessions, members can still route Claude Code through a cloud provider or gateway, but such sessions don't get the configuration and are rated Not covered. That applies to an LLM gateway, a custom base URL, Microsoft Foundry, Amazon Bedrock and Google Cloud's Agent Platform.